A university research engineer named Tomás is writing his first Terraform block to read a stored text document about lab protocols. He wants to know the one thing he must fill in, and which settings he may leave out.

In the Anthropic Terraform provider (public beta), the `anthropic_beta_memory` data source reads a memory, a text document at a path inside a memory store. It has a single required argument: `memory_store_id`, a String holding the ID of the store that contains the memory. Store IDs look like `memstore_...`. Four arguments are optional: `memory_id`, `find_one_by`, `view` and `betas`. Tomás supplies the store ID and, because he knows which document he wants, adds its `memory_id`.

```hcl
data "anthropic_beta_memory" "protocols" {
  memory_store_id = "memstore_..."
  memory_id       = "mem_..."
}
```